Dmitri, an Owner at an architecture firm, is piloting Claude in Slack and has switched it off everywhere except one channel. He added a rule to join channels starting with `proj-`, yet when `proj-library` was created, Claude never appeared.

This is how Claude Tag's **Auto-join channels** table works. An auto-join pattern doesn't turn Claude on in a channel, and Claude doesn't join a matching channel while the **Enable Claude Tag** switch that covers it is off. A new channel has no setting of its own. It follows its workspace's setting or, when the workspace has none, the setting on the **Slack** page, which Dmitri turned off.

To have Claude respond in `proj-library` while it stays off elsewhere, he invites Claude in Slack, opens the channel's page under **Claude's access > Channels**, and turns on **Enable Claude Tag in this channel** at the top of the **General** tab.